Priya runs a company LLM gateway that exposes an internal alias, `team-default`, backed by a model with a much smaller window than a million tokens. She wonders how much conversation Claude Code thinks that alias can hold.

Since v2.1.323, Claude Code has assumed a 1M token context window by default for any model ID it doesn't recognize, and a gateway alias is such an ID. The context window is the amount of text a model can take in at once. The assumption applies whichever way the developer connects: the Amazon Bedrock or Agent Platform format, the Anthropic Messages format, or a Claude apps gateway sign-in.

The correction belongs on the client. Claude Code has a client-side setting that declares the real window of a gateway or custom model ID, and Priya should use it so the 1M default no longer stands in for her alias's true size.